**Data that stays out of a public MCP discovery document**

Credentials, data tied to a particular user or session, proprietary logic, and internal network topology are four kinds of content that a Model Context Protocol (MCP) server MUST NOT place in its pre-connection metadata document. The reason is that the document is publicly accessible over HTTP. The document in question is the MCP Server Card, and the prohibition is the information disclosure requirement of SEP-2127, a proposal created on 2026-01-21 and preserved in Final status as a historical record.